**Overeagerness in Claude Opus 4.5 and Claude Opus 4.6**

Overeagerness is the tendency of Claude Opus 4.5 and Claude Opus 4.6 to overengineer. It takes three forms: creating extra files, adding unnecessary abstractions, and building in flexibility that nobody requested. The remedy is specific prompt guidance that keeps solutions minimal. Anthropic's sample prompt for this opens with:

```text
Avoid over-engineering. Only make changes that are directly requested or clearly
necessary. Keep solutions simple and focused:
```

The full sample then gives rules for scope, documentation, defensive coding and abstractions.